"I'll check the current weather in New York City for you." opened an example web search stream from Claude Opus 5.6 (`claude-opus-5-6`) on the Messages API, as a `text` block at index 0. The search call came next at index 1 as `server_tool_use`, and the results followed at index 2 as `web_search_tool_result`. The answer itself started in another `text` block at index 3, and the final block closed at index 17. No second request was involved. The `message_delta` event near the end of that stream gave `end_turn` as the `stop_reason`.